Someone who wants to know why a competitor ranks above them, or which of their campaigns are paying off, is asking a question that one Claude marketplace plugin says it helps answer. Choosing keywords to target and following website traffic over time appear among the same stated uses. All four are how the listing for OpenRush, a search engine optimization plugin, describes its usefulness.